**The EFS maintenance role has `s3:DeleteObject`. So it can wipe object versions for good, correct?**

Not correct: its deletes are soft deletes, and it never removes an object version. The Enterprise Frontier Safeguards (EFS) role `anthropic-efs-${RoleDigest}-maintenance`, named with the stack's 20-character `RoleDigest`, has `s3:DeleteObject` on the versioned bucket but lacks `s3:DeleteObjectVersion`.

Under `slab/`, `media/`, `slab-manifest/` and the matching folders in `safeguards-data/`, the CloudFormation template allows it these actions:

```yaml
Action: ["s3:GetObject", "s3:GetObjectVersion", "s3:PutObject", "s3:DeleteObject", "s3:AbortMultipartUpload", "s3:ListMultipartUploadParts"]
```

Beyond reading, writing and soft-deleting there, the role reads the inventory reports under `inventory/` and `safeguards-data/inventory/`. It reads the bucket's configuration as well, with actions such as `s3:GetBucketVersioning` and `s3:GetLifecycleConfiguration`.